**Getting a teammate to take on a predefined role**

To have your auth module audited by a Claude Code teammate that follows a role you already defined, say which role in the same prompt that asks for the teammate:

```text
Spawn a teammate using the security-reviewer agent type to audit the auth module.
```

Here "security-reviewer" is the name of a subagent definition, and mentioning it is how you select that definition for the teammate. This belongs to Claude Code's agent teams feature, where a lead session spawns independent Claude Code instances. The feature is off by default and experimental; `CLAUDE_CODE_EXPERIMENTAL_AGENT_TEAMS=1` turns it on.